**I added progress updates to Anthropic's reference Python loop for async tools, and my skip check sees old results while Claude is waiting. What's going on?**

The check runs too early. On the Messages API, Claude calls the `wait` tool when it needs a slow result, and the loop holds that call, meaning it leaves it unanswered for a while. The loop stores a response only once each of its calls has a result, so during a hold Claude's response isn't in `messages` yet.

That affects `last_results`, the dictionary of results in the last message while no response from Claude follows it. Throughout the hold, it still contains the results from before that response. Decide whether to skip an update only after `add_response`, the step that stores the response, has run.